A wiki page titled "Console setup, 31 steps" guides new hires at a parcel-locker company through creating workspaces, service accounts and agents by hand. It goes stale with every change, and the team already describes the rest of its infrastructure in files under version control.

Claude Platform resources can be managed the same way with the Terraform provider, released in beta on December 3, 2026. It installs from the Terraform Registry with the source address `anthropics/anthropic`.

Two groups of resources were covered. The organization resources included workspaces, service accounts, Workload Identity Federation issuers, and federation rules. The Claude Managed Agents resources included agents, environments, vaults, and skills. The workspaces, service accounts and agents on the wiki page are all among them, so those steps can become code. Coverage differs on the cloud platforms: on Amazon Bedrock, it managed agents, memory stores, and memories.